**`SystemMessage` subtypes (Claude Agent SDK)**

`SystemMessage` is the Claude Agent SDK message type for session lifecycle events, and its `subtype` field says which event occurred:

- `"init"` holds session metadata for the run.
- `"compact_boundary"` fires after compaction.
- `"informational"` carries plain-text status banners from the agent loop.
- `"worker_shutting_down"` signals that the host is exiting or that Remote Control disconnected.

TypeScript models these differently: every subtype except `"init"` is a separate type in the `SDKMessage` union instead of a subtype of `SDKSystemMessage`.